**What do I type after `dotnet add package`?**

*Starting a console app that calls Claude. I tried guessing the NuGet name from the repo name and got nowhere. What's the package called?*

The package name is `Anthropic`, and its NuGet page is https://www.nuget.org/packages/Anthropic. Install the Anthropic C# SDK with:

```bash
dotnet add package Anthropic
```

Your project needs .NET Standard 2.0 or later. Watch the version number if you copy a reference from an older project: `Anthropic` is the official SDK as of version 10, while versions 3.X and below under that name were the tryAGI community-built SDK. That client now lives at `tryAGI.Anthropic`, and projects that need to keep it should update their package reference to that name.